The status page for a library's book-recommendation assistant maps every finished investigation request to one of two labels: "received" or "failed". Its developer needs to know which field should drive the label.

In Enterprise Frontier Safeguards, a beta on Claude Platform, each request is a Safety Case, stored as a JSON file under `review-cases/`. Once its `status.type` is `closed`, the field to inspect is `status.reason`. A `status.reason.type` of `responded` confirms that Anthropic received the team's response, so "received" fits. A `null` value in `status.reason` doesn't justify "failed", because it can appear even when Anthropic has the response. The page needs a third label, such as "unconfirmed", for that outcome. To settle it on Claude Platform, the developer can read the same Safety Case through the Safety Cases API, which always gives a reason.